"The list is frozen," a student tells her lab partner. She has opened a Claude Code dialog with several tabs, she can see a list of entries under the current tab, and her keypresses do nothing to that list.

The list is working as designed. In a tabbed dialog, Claude Code places keyboard focus either on the tab row or on the tab's content, and a list in the content responds to keys only while it has focus. `Up` and `Down` move focus between the two areas.

She uses those arrow keys to bring focus from the tab row into the content, and the list starts responding. To change tabs afterwards, she moves focus back to the tab row and uses `tabs:next` (Tab or Right) or `tabs:previous` (Shift+Tab or Left). Some dialogs, such as `/help` and `/sandbox`, accept those tab-switching keys from inside the content too.